Where a request goes and which proxy it passes through are two settings in the Anthropic Python SDK. The destination comes from `base_url` on the `Anthropic` constructor, or from the `ANTHROPIC_BASE_URL` environment variable. The proxy address goes to the `proxy` argument of `DefaultHttpxClient`, a class imported from `anthropic` and supplied through `http_client`.

```python
from anthropic import Anthropic, DefaultHttpxClient

proxied = DefaultHttpxClient(proxy="http://my.test.proxy.example.com")

client = Anthropic(
    base_url="http://my.test.server.example.com:8083",
    http_client=proxied,
)
```

Adding `transport` alongside `proxy` doesn't combine them. Requests take the proxy and skip the transport.